An environmental nonprofit wants summaries on many topics for its education site. The deadline is next week and the budget is tight, so its Go developer would like to hand Claude the whole list at once and come back later.

The Claude Message Batches API handles this asynchronously at 50% of standard prices. In the Anthropic Go SDK, `client.Messages.Batches.New` creates the batch. Every entry in `Requests` pairs a `CustomID`, used later to match the result, with its `Params`:

```go
batch, err := client.Messages.Batches.New(ctx, anthropic.MessageBatchNewParams{
    Requests: []anthropic.MessageBatchNewParamsRequest{
        {
            CustomID: "request-1",
            Params: anthropic.MessageBatchNewParamsRequestParams{
                Model:     "claude-opus-5-6",
                MaxTokens: 16000,
                Messages: []anthropic.MessageParam{
                    anthropic.NewUserMessage(anthropic.NewTextBlock("Summarize climate change impacts")),
                },
            },
        },
    },
})
if err != nil {
    log.Fatal(err)
}
fmt.Println(batch.ID, batch.ProcessingStatus)
```

The returned value describes the batch. `batch.ID` is what later status checks and result retrieval need, and `batch.ProcessingStatus` reports where processing stands. More topics mean more entries in the slice.